# Troubleshooting: an MCP tunnel on Claude Platform carries no traffic

This entry applies to MCP tunnels on Claude Platform, the Claude API research preview that connects a workspace to private Model Context Protocol (MCP) servers. When a newly deployed tunnel does not work, check these requirements in turn.

**Provisioning or token rotation does not complete.** The setup component contacts `api.anthropic.com` on port 443 over TCP for both tasks. Confirm that your egress rules permit it.

**cloudflared cannot reach the tunnel edge.** cloudflared is Cloudflare's open-source connector, one of the two stack components in your network. Its connections to the tunnel edge are outbound-only, so look at egress rules. At runtime it needs port 7844, over both TCP and UDP, to `198.41.192.0/19` and `2606:4700:a0::/44`. A rule that opens only 443 does not cover this path.

**The network looks fine, but Anthropic never connects.** Check whether a certificate authority (CA) certificate is registered. Anthropic will not connect to a tunnel before one is, which is how payloads stay encrypted whenever they cross Cloudflare's network. With manual authentication, registering the CA in the Claude Console is your task, along with supplying the tunnel token from the Console and a server certificate that the registered CA signed.

**Traffic arrives but does not reach an MCP server.** Look at the proxy, Anthropic's routing component. It needs runtime connectivity to your upstream MCP servers on whichever ports you configured. It also validates that each upstream IP is inside an allowed range, so compare the server's address with that range. Because the proxy selects the upstream server by hostname, verify that the hostname in use corresponds to the server you intend to call.